**Two engineers on keeping notes between sessions**

Dana and Ilya are building on Claude Managed Agents (beta, header `managed-agents-2026-04-01`), and their agent runs in a `limited` cloud sandbox.

**Dana:** I want a script in the sandbox that saves the agent's notes by creating memories through the Claude API. The restrictions begin on December 14, 2026, so we have time.

**Ilya:** Not for that call. Most errors do arrive in stages from that date, but three groups fail before it: changes to memory stores and memories, creating or updating an `mcp_oauth` vault credential with a `refresh` block, and validating an `mcp_oauth` credential.

**Dana:** Even with a key from the session's organization?

**Ilya:** With any organization's key. Creating, updating or deleting a memory store or a memory returns 403. So does archiving a store or redacting a memory version.

**Dana:** Then how does the agent save anything?

**Ilya:** Through files. Memory stores are mounted under `/mnt/memory/`, and the restrictions apply only to Claude API calls. The agent reads and writes files there, within whatever each store's access mode allows.

**Dana:** The script also reads memory versions with a key from our partner's organization. That works at the moment.

**Ilya:** It will start returning 403 at some stage from December 14, 2026. A key from another organization gets that error on reads of memory stores, memories and memory versions. It gets the same on reads of agents, sessions, environments and deployments, and on reading or archiving vaults and vault credentials.

**Dana:** So the notes go to the mount, and that read moves out of the sandbox now, even though it hasn't failed yet.